**How many nonprofits does the Benevity plugin for Claude search?**

*Question: Benevity plugin for Claude. It only covers a few thousand charities, right?*

No, the stated number is far larger. According to its listing on the Claude marketplace, the Benevity plugin searches Benevity's database of more than 2.3 million verified nonprofits. The wording is "more than 2.3 million," so the figure is a lower bound and not an exact count. The database belongs to Benevity, and the listing describes the nonprofits in it as verified. Users search that database through the plugin to find trusted causes that they can donate to or volunteer with.